More than 600,000 organizations and 1.2 million sessions, anonymized and aggregated, made up the data collected from May 11 to 31, 2026. To see what kinds of work people were doing, Anthropic had an automated classifier sort those sessions into 20 categories of work. The results formed the basis of Anthropic's article on usage of Claude Cowork, titled "How people are using Claude Cowork."